Skiers ask a resort's .NET chat app about conditions on the mountain, and Claude fetches them from an outside weather service. On stormy days that service drops requests. The developer sees nothing in the logs and has no say over the wording that reaches Claude.

The app uses the C# SDK's tool runner (beta), the helper that runs Claude's tool calls in a loop. This runner exposes no hook for inspecting a result before it goes out, so the fix belongs inside the tool's `Run` delegate: catch the failure, log it, and throw `BetaToolError`.

```csharp
catch (HttpRequestException ex)
{
    // Log the failure here, before Claude sees it.
    throw new BetaToolError($"Weather service unavailable: {ex.Message}");
}
```

The runner turns that exception into a `tool_result` with `is_error: true` and the supplied text. The C# SDK doesn't log failed tools itself, which makes the catch block the place for logging.